The owner of a small bicycle shop checks a distributor's website every morning to see whether anything on it has changed. She would also like to gather information from many catalog pages at once, and she wants to keep an eye on how much of a service's allowance such work uses up.

The Claude marketplace listing for the Firecrawl plugin names features for each concern. Beyond searching and extracting web data, the listing says Firecrawl also supports browser interactions, multi-page crawls, structured research jobs, website change monitoring, and account credit-usage checks. Website change monitoring addresses her morning routine. A multi-page crawl, which covers many pages rather than one, fits the catalog. Account credit-usage checks answer the question about consumption. She can start from the "Add to Claude" link on the Firecrawl listing.